A backend developer types `/resume billing` into Claude Code's agent view, hoping to jump straight to an old conversation, and gets the message `isn't available in agent view`.

Agent view (in research preview, opened with `claude agents`) lists background sessions, and its picker of past sessions opens only under certain conditions. `/resume` fails with that message in four cases:

* it names an id or a search term
* the view is scoped with `--cwd`
* the view was started with `--safe-mode`
* the view was opened with a flag such as `--permission-mode` or `--settings`

His case is the first one, so he retypes `/resume` without the word after it and picks the session from the list. Had a flag been the cause, the fix would be to relaunch from the shell without it and then type `/resume` alone:

```bash
claude agents
```